Planning how long an application can stay on a given Claude model depends on two things: where the model stands in its lifecycle, and what Anthropic has committed to about retiring it. Claude Platform gathers both for all Claude models, Claude Mythos 5 included, at https://platform.claude.com/docs/en/about-claude/model-deprecations. The title of that page is "Model deprecations".